**Q: Which organization do I finish EFS setup in if the portal ends up adding a second one?**

Use the one the portal set aside for customers. While you prepare to offer Enterprise Frontier Safeguards (EFS) on Claude Platform, the Verification Portal (portal.anthropic.com) may create or link another organization for customer use. When it does, carry out all the remaining steps there: checking access, connecting the bucket and creating the workspace. One case calls for a halt. An organization that processes protected health information (PHI) doesn't get EFS, so if yours does and the portal offers no other organization, stop and ask your Anthropic account team.